A same-value save of a Security posture attestation may have been made only to edit its comment, since a comment can be changed only through a new save. The recorded activity looks like that of any other save with the same value. It holds no comment text and no field showing whether a comment is present, because the Activity Feed of Anthropic's Compliance API does not record attestation comments.